**`tags` on Get Token Usage By Dimension**

`tags` is an optional object parameter that filters `GET /v1/organizations/analytics/usage`, a beta Claude API endpoint, by tag value. `tags[claude_project][cost_code][]=CC4410` matches the tags of the claude.ai Project the usage ran in. `tags[claude_apps][cost_code][]=CC4410` matches the value that `tags.claude_apps[cost_code]` shows in `group_by[]`. The request gets a 400 when it uses a parent organization's API key or when the organization can't use these tags. Keys and values are part of the URL, so they can appear in request logs.

```
GET /v1/organizations/analytics/usage?starting_at=2026-03-01T00:00:00Z&tags[claude_project][cost_code][]=CC4410
```